Average handling time is the duration from the start of a support ticket to its resolution, and it serves as a success criterion for ticket routing with Claude or any other approach. Benchmarks differ widely by industry and complexity, but many organizations try to stay under 24 hours for non-critical issues. Customer satisfaction (CSAT) scores, often gathered through post-interaction surveys, are a further criterion: aim for 90 percent or higher, with top performers often reaching at least 95 percent.